**How do I turn my finished launch design into a Claude skill?**

Ask for it in the same chat where you made the design, since Claude builds the skill from that conversation. A skill is a process written down so Claude can repeat it. Give it a name such as launch-design-process and describe what it should do:

```
Turn the process we followed for this design into a skill called launch-design-process. For any launch I name, it should lay out the artboards I ask for to our brand guidelines, and use the approved quotes, numbers, and product lines word for word. It should cite where each one came from, apply the corrections I gave you in this chat, and list any wording that is its own.
```

Save the skill when Claude finishes. If skills are off for you, reuse your first message.